During a chat about how interest compounds on a loan, Devon, a first-time home buyer, saw a chart appear in the middle of Claude's reply although he hadn't requested one. A day later he asked Claude a different question, got only text, and wondered whether he had missed a setting.

What he saw was an inline visual: a diagram, chart or interactive piece that Claude builds as part of its answer. There are two ways to get one. Claude triggers it on its own when a visual would help the explanation, which accounts for the chart Devon didn't ask for. A user can also ask Claude for one directly.

When Devon wants a picture and none has appeared, he can put the request in his message, for example: "Show me with a visualization how the split between interest and principal changes over the life of the loan."